A log line containing `is below minimum supported version` tells you to upgrade the tunnel stack of an MCP tunnel in Claude Enterprise. It comes from the tunnel client. Most installs upgrade to the latest release. The exception is a research preview tunnel running a release before 3.0.0, which follows the upgrade from research preview. In claude.ai, a research preview tunnel's page shows a **Beta** badge or **Beta token**, or has no **Connect tokens** section.